**Q: I'm new to this and my manager asked me to look into "Claude on AWS." What is it supposed to do for us, in broad terms?**

Anthropic describes Claude on AWS as serving three purposes inside an AWS environment: giving a team a thinking partner, building agents, and shipping AI products to customers. The arrangement pairs Anthropic's frontier models, which Anthropic describes as focused on safety, with the customer's own AWS account, billing, and procurement controls. On the infrastructure side, Anthropic says Claude on AWS runs on AWS scale and uptime and is built for enterprise workloads. For the work itself, Anthropic lists reading long documents, following complex instructions, writing and refactoring code, and working through problems among Claude's capabilities.